**`TranscriptsWritesNamingTheKey`**

`TranscriptsWritesNamingTheKey` is the statement that permits transcript writes in the Amazon S3 Terraform file for Enterprise Frontier Safeguards (EFS):

```hcl
{
  Sid      = "TranscriptsWritesNamingTheKey"
  Effect   = "Allow"
  Action   = "s3:PutObject"
  Resource = "${local.bucket_arn}/transcripts/*"
  Condition = {
    StringEquals = {
      "aws:SourceIdentity"                             = "anthropic-efs-transcripts"
      "s3:x-amz-server-side-encryption"                = "aws:kms"
      "s3:x-amz-server-side-encryption-aws-kms-key-id" = aws_kms_key.retention.arn
    }
    Null = { "s3:if-none-match" = "false" }
  }
},
```

The write must request SSE-KMS, identify the bucket's key by full ARN, and carry `If-None-Match`, which makes S3 refuse a name that is taken. The code belongs to a review-only copy; customers run only the **Connect storage** dialog box's file.